**Availability of the Connectors API**

The Connectors API is a beta part of the Claude API that is available to Claude Enterprise organizations only. It includes the Deny Connector Request endpoint, `POST /v1/organizations/connector_requests/{directory_connector_id}/deny`, which denies every member waiting on one connector from the connector directory. Two kinds of organization are excluded: Claude Platform (Claude Console) organizations, and organizations with HIPAA readiness enabled. Requests to the endpoint must carry the beta header `anthropic-beta: ce-connectors-2026-09-16`.